**Q: Contenta Converter plugin for Claude: what can it do, and how many formats?**

Its Claude marketplace listing names six kinds of image work: batch image conversion, resizing, effects, metadata, PDF albums and slideshows. The listing puts format coverage at "100+ image formats." Batch conversion means converting many images in one job instead of one at a time. So the plugin goes beyond changing file types, since it also handles image metadata and can assemble pictures into a PDF album or a slideshow. An AI agent drives all of this through Contenta Converter on a Windows PC, working locally on your files.